To find out when a workspace was opted in to or out of a clearance grant, look in the Claude Compliance API activity feed for entries that record a grant request being created or changed. Each such entry names the kind of grant in `grant_type`, identifies the workspace in `workspace_id`, and gives the opt-in or opt-out choice in `opt_decision`. These entries have the type `platform_clearance_workspace_grant_request_set`, and the `activity_types[]` filter selects them:

```
GET /v1/compliance/activities?activity_types[]=platform_clearance_workspace_grant_request_set
```